**Q: Stricter relation scoring for the claude-cookbooks knowledge graph eval: how?**

Add a predicate-similarity check. The knowledge graph evaluation in Anthropic's claude-cookbooks repository credits a relation whenever both of its canonicalized endpoints match a hand-labeled gold (source, target) pair, and it ignores the predicate, which is the wording that labels the link. A wrong label such as "destroyed" would therefore pass where "commanded" is correct.

The evaluation's README says that stricter scoring would require adding a check on predicate similarity, and its example is one Claude judge call per candidate pair. The README describes this check as something you would add yourself.